Users can't reach Claude Enterprise from Claude Desktop's welcome screen when either of two settings is in effect on a computer that kept its cloud provider keys: a `deploymentMode` of `3p`, or a `disableDeploymentModeChooser` that remains set. The remedy has two parts. Both keys come out of the policy or profile, and a bootstrap server that supplies settings must stop returning `disableDeploymentModeChooser`. The welcome screen link that these settings hide is **Or sign in with Claude.ai**.